**Q: Does the single-agent-loop skill do all of its work from its own instructions, or does it rely on other commands?**

It relies on other commands for part of the work. The single-agent-loop skill, in Anthropic's single-agent-loop-kit repository on GitHub, moves a multi-agent system toward one agent loop through a series of step files. Those steps hand off to six commands where the commands do the job better than the skill's own text:

- `/claude-api build-eval`
- `/claude-api hillclimb`
- `/claude-api prompt-audit`
- `/claude-api cost-optimize`
- `/skill-creator`
- `/skill-doctor`

Between them, these commands cover building evals, tuning prompts and tool descriptions, spotting instructions meant for older models, profiling spend, writing and auditing skills, and reporting each skill's cost and usage.